The Claude Cookbooks issue guidelines, kept in `.github/ISSUE_GUIDELINES.md` of anthropics/claude-cookbooks, describe what a good bug report contains. It names the specific file or notebook affected, gives steps to reproduce the issue, and sets expected behavior against actual behavior. It also states the reporter's environment, meaning the Python version and the operating system (OS).